# How to set a Plugin's served version with curl

These steps use the Update Plugin endpoint of the Plugins API to pick the stored version of an organization-owned Plugin that members receive. The Plugins API is for Claude Enterprise organizations, excluding those with HIPAA readiness enabled, and is not offered to Claude Platform (Claude Console) organizations. The call pins the served version, and pinning cannot currently be undone.

**1. Get the right credential.** Use an Admin API key that has the `write:plugins` scope. That is the credential this endpoint accepts.

**2. Collect two IDs.** Put the Plugin ID, prefixed `plugin_`, in `PLUGIN_ID`. Find the exact ID of the version to serve, prefixed `pluginver_`, since `latest` is not a permitted value for `served_version_id`.

**3. Choose headers.** The beta header `anthropic-beta: ce-plugins-2026-09-01` is optional here. If you leave it out, you must send `anthropic-version`, as the command below does.

**4. Send the request.**

```bash
curl https://api.anthropic.com/v1/organizations/plugins/$PLUGIN_ID \
    -H 'Content-Type: application/json' \
    -H 'anthropic-version: 2026-10-21' \
    -H "Authorization: Bearer $ANTHROPIC_API_KEY" \
    -d '{
          "served_version_id": "pluginver_01KaZmQpRsTuVwXyZ2b4c6d8"
        }'
```

This is a `POST` to `/v1/organizations/plugins/{plugin_id}` with a single body parameter.

**5. Read the response.** Success is HTTP 200 with a `BetaPlugin` object, whose `type` is `plugin`. Look at `served_version_id` and `served_version_pinned` to see the serving state. The object also includes `latest_version_id`, `content_scan`, `components`, `owner` and `marketplace_id`.